`meeting-prep-agent` is the wealth-management template among the Claude Managed Agent templates in Anthropic's `anthropics/financial-services` repository. It prepares a briefing pack before every client meeting. Its steering event, the message sent to the agent's session, identifies both the client and the meeting:

```
Briefing pack for <client-id>, meeting <event-id>
```

Three leaf workers act as its subagents: profiler, news-reader and pack-writer. The `Write` tool is given to pack-writer only.